**How to Connect Paxton Legal Research to Claude and Start a Search**

Paxton Legal Research is a connector for researching U.S. law in Claude. The setup depends on whether you already have a Paxton account.

*If you are already a Paxton customer*

1. Connect Paxton Legal Research to Claude.
2. Sign in with your Paxton account. Paxton states that MCP (Model Context Protocol) access is included without a separate MCP fee, and that it uses your existing account and organization access.

*If you are new to Paxton*

1. Sign up at https://app.paxton.ai/sign-up.
2. Wait until your account has legal research access.
3. Connect to Claude after that access is in place.

In a Claude workspace, an administrator may need to enable the connector before you can use it.

*Running your first search*

The Paxton Legal Research listing recommends this order of work:

1. Begin with a jurisdiction and a specific question.
2. Ask Claude to find the relevant authorities, meaning the legal sources that bear on that question.
3. Have Claude read the supporting passages.
4. Ask Claude to separate holdings from arguments or quoted material. A holding is what a decision actually decides, as opposed to a position argued in the case or text quoted from elsewhere.
5. Follow the citations and review each source yourself.